**I assumed a Claude agent loop runs until it's done and can't wait for a human midway. Is that true?**

No, the harness can hold the loop. Claude Code demonstrates this: it promotes question-asking to a dedicated tool, and that tool blocks the agent loop until the question is answered. It also renders the question as a modal with options. The pattern carries over to an agent you build on the Claude API. Claude emits tool calls and your harness handles them, so a dedicated tool for asking the user gives your code a recognizable, action-specific hook. When that call arrives, the harness can display the question and keep the agent paused until the user responds.